Dana manages internal tools for a design agency. Her predecessor installed a chat assistant from sample code that has since changed homes, and she must estimate how much work it takes to adopt the new copy.

The assistant is the Slack × Claude Managed Agents app, which moved from `anthropics/claude-cookbooks` to `anthropics/claude-quickstarts`. Claude Managed Agents is Anthropic's hosted runtime for stateful, tool-using agents. According to the claude-cookbooks README, the app behaves the same after the move, and three things changed for people who set up the old version:

1. The agent and environment are defined in `agents/slack-assistant/*.yaml` and created with `./agents/setup.sh` and the `ant` CLI. `bun run setup` is gone.
2. The Anthropic webhook route is `/managed-agents/webhook`, not `/cma-webhook`. The endpoint URL has to be updated in Claude Console → Manage → Webhooks.
3. Configuration is read from `.env`, not `.env.local`.

Dana's estimate covers those three items.